**Q: Someone sent me a tracker they made as a Claude artifact. If I type things into it, can other people see what I entered?**

They might. Some Claude artifacts save information that everyone who opens them can see, and items in a shared tracker are a typical case. This is called shared storage. Before you enter sensitive information, check whether the artifact uses it. The audience can extend past your coworkers: if the artifact is shared with "Anyone with the link," people outside the organization can read the saved information once they sign in to Claude, although they can't change it.